# Five mistaken beliefs about the Anthropic Java SDK, corrected

The first four beliefs concern tool classes. A tool class is a Java class passed to `addTool()` on the builder of the beta `MessageCreateParams` class, from which the SDK generates the JSON schema of a tool for Claude.

**"A tool's name must follow its class name."** That holds only by default, when the SDK converts the simple class name to snake case and `GetWeather` becomes `get_weather`. Annotating the class with `@JsonTypeName` sets a different name.

**"To hide a `public` field from the schema, I have to change its visibility."** The field can stay `public`. Mark it with `@JsonIgnore` and the generated parameter schema leaves it out. A `public` getter method can be excluded in the same way.

**"Only `public` members can be tool parameters."** A field or getter method that isn't `public` joins the parameter schema once it carries `@JsonProperty`.

**"One annotation describes everything."** There are two, and they apply at different levels. `@JsonClassDescription` goes on the class and states when and how to use the tool, while `@JsonPropertyDescription` goes on a parameter and describes it in detail:

```java
@JsonClassDescription("Get the weather in a given location")
static class GetWeather {

    @JsonPropertyDescription("The city and state, e.g. San Francisco, CA")
    public String location;
}
```

**"Message batches need a separate client."** Batch processing is reached from the same `AnthropicClient` that sends ordinary messages. The namespace for it is `client.messages().batches()`.